Tasha, an enthusiastic art teacher at a US elementary school, wants all her colleagues to have Claude. One evening she decides to file the school's application herself from her personal email account, because that is the inbox she checks at home.

Her school is eligible, since US K-12 schools and districts qualify for a Claude for Teachers organization, a free Claude Enterprise organization for staff. Her application would miss two requirements, though. The person applying must be authorized to set up technology for the school or district, and must apply with a school or district email address. A personal address doesn't meet the second rule, and Tasha has no authority over the school's technology. She can pass the request to someone who does, such as school IT staff or a district technology leader. She can also sign up for Claude for Teachers as an individual teacher.